**What multiplier applies to prompt cache reads on Claude Fable 5.2?**

*My cost spreadsheet derives cache reads from the input price. Did the factor change from 5.1, and are refreshes priced differently from hits?*

The factor is 0.025 times the base input price for Claude Fable 5.2 and Claude Mythos 5.2, and it's unchanged from Claude Fable 5.1 and Claude Mythos 5.1. Hits and refreshes both count as cache reads, so a single rate covers them. With the 5.2 models' $8 base input price, 0.025 × $8 gives $0.20 USD per million tokens. Cache read pricing differs by model, so apply 0.025 to these four models and look up the figure separately for any others in your sheet.